A deployment run (ID prefix `drun_`) is the record that Claude Managed Agents (beta header `managed-agents-2026-04-01`) normally writes for every trigger attempt of a scheduled deployment, whether the attempt succeeds or fails. Losing the deployment's agent is the exception. When that agent is archived or deleted, the deployment becomes archived, no run is recorded for the event, and no more sessions are created. The Python SDK listing of failures below therefore contains no entry for it.

```python
for run in client.beta.deployment_runs.list(deployment_id=deployment.id, has_error=True):
    print(run.created_at, run.error.type, run.error.message)
```